**Inherited a folder from a former contractor: an Agent Skill with a `SKILL.md`, some scripts, and a few images. Origin unclear. Can I skim the Markdown and run it?**

Skimming isn't enough. A Skill of unknown origin is untrusted, so if you must use it with Claude, apply extreme caution and audit it thoroughly before running it. Review every bundled file: `SKILL.md`, the scripts, the images, and any other resources. Look for:

- unexpected network calls
- unusual file access patterns
- operations that don't match the Skill's stated purpose

The damage a malicious Skill can do depends on what access Claude has while running it. Possible outcomes include data exfiltration, unauthorized system access, and other security risks.